`@Generable` marks a Swift type for structured output in Claude for Foundation Models, the beta package that runs Claude behind Apple's Foundation Models framework on the OS 27 betas. Properties are described with `@Guide(description:)`, the type is requested with `generating:`, and `response.content` holds a value of that type. Structured output requires a model whose capabilities include it, and all compiled-in model constants, such as `.sonnet5` and `.opus5_5`, do. Here `session` is a `LanguageModelSession`.

```swift
@Generable
struct Trip {
  @Guide(description: "Destination city") var destination: String
  @Guide(description: "Length in days") var days: Int
}

let response = try await session.respond(to: "Plan a trip to Tokyo.", generating: Trip.self)
print(response.content.destination)
```